Identity administrator Svetlana has been asked how sign-in works for the Model Context Protocol (MCP) servers her developers connect to. Her notes so far are scraps from chat threads.

Six Specification Enhancement Proposals (SEPs), MCP's vehicle for major changes, address authorization. All are Standards Track and Final:

- SEP-985: align OAuth 2.0 Protected Resource Metadata with RFC 9728 (created 2025-07-16)
- SEP-990: enterprise identity provider (IdP) policy controls during MCP OAuth flows (2025-06-04)
- SEP-991: URL-based client registration using OAuth Client ID Metadata Documents (2025-07-07)
- SEP-1046: OAuth client credentials flow (2025-07-23)
- SEP-2207: OIDC-flavored refresh token guidance (2026-02-04)
- SEP-2468: recommend the issuer `iss` parameter in MCP auth responses (2026-03-25)

Final means finalized with the reference implementation complete. Since Svetlana manages the identity provider, SEP-990 is the closest match, at `/seps/990` on the MCP docs site.